A board member at a relief charity is preparing a strategy discussion and must decide whether AI spending should go toward the charity's own staff or toward the groups it works with on the ground. Nayid Orozco, AI Solutions and Delivery Manager at the humanitarian organization Prosper Global, addressed this choice in an interview with Anthropic about Prosper Global's use of Claude. In Orozco's view, much of the humanitarian sector is focused on its own use of AI. Prosper Global thinks the bigger prize lies elsewhere: improving the performance of local and hyper-local actors, because that is where impact is actually made. For Prosper Global, which works with a wide range of mostly local partners, this means helping those partners access and use AI, not only using it internally.